"Sensitive information" has a specific meaning in Model Context Protocol (MCP) elicitation, the feature that lets servers request user input through the client. In the 2026-07-28 specification, the term covers secrets and credentials that grant access or authorize transactions, which servers must not request in form mode. General contact or profile details, such as a name, email address or username, are not categorically prohibited in form mode. Asking for them is left to the server's discretion and remains subject to the user's ability to review and decline.